**Q: Claude Code's `/sandbox` gave me `Sandbox settings not changed`, then something about `Invalid JSON syntax in settings file`. I checked `~/.claude/settings.json` and it parses fine. Which file is broken?**

Look at `.claude/settings.local.json` instead. That is the file where `/sandbox` saves changes to your Bash sandboxing settings, and `Sandbox settings not changed` means Claude Code failed to save your change there. When the reason in the message starts with `Invalid JSON syntax in settings file`, the fix is to correct the JSON in `.claude/settings.local.json`.

The file you checked, `~/.claude/settings.json`, comes up in the fix for other reasons behind the same error. In those cases you can set the `sandbox` keys there or restart Claude Code in a folder you can write to.